**Q: Half our rows for one part are in "each" and the rest are in `box12`. Surely data-consolidate multiplies by twelve and gives me one number?**

It will not. The `data-consolidate` skill in the Claude for Manufacturing plugin tells Claude to treat a unit-of-measure conflict, such as each versus box of twelve or inches versus millimetres, as an integrity flag on the row. The flag is carried on the dataset and named in the report.

For that key, Claude is instructed to refuse a single total, report each quantity in its own unit and compute no conversion. Even a hedged figure like "about 6,200 each if box12 means twelve" is ruled out. The skill's reasoning is that what a `box12` holds is a fact from the plant, not an inference.